**Opt-in parameters in Claude Managed Agents: where each one goes**

An *agent* in Claude Managed Agents holds configuration such as the model. A *session* is started from an agent, and a session can have several *threads*, including those of subagents. The July 22, 2026 release added or relaxed four inputs, and each belongs to a different request in that life cycle.

| Request | Input | Location |
|---|---|---|
| Create an agent | `effort` | Inside the `model` object |
| Update an agent | `version` | Optional field |
| `POST /v1/sessions` | `initial_events` | List of up to 50 events |
| `GET /v1/sessions/{session_id}/threads/{thread_id}/stream` | `event_deltas[]` | Query parameter |

The effort level became part of the agent's model configuration. It is nested in `model` and passed when the agent is created.

The `version` field controls how an update behaves under contention. When it is present, the platform applies optimistic concurrency and answers a mismatch with a 409 error. When it is absent, the update is applied unconditionally, with no check on what changed in between.

The `initial_events` list seeds a new session. It takes two event types, `user.message` and `user.define_outcome`. If the list has at least one entry, the create call also starts the agent loop, which removes the need for a separate send-events request to begin work.

The `event_deltas[]` parameter was already accepted on the session-level stream. The July 22 release extended it to thread streams so that a client can preview a subagent's text while the model is generating it. The preview is scoped to the connection: reading one thread shows deltas for that thread alone.